**Q: We plan to port our Zoom Meeting SDK app from Windows to macOS and Linux. My understanding is that every controller is available on all three platforms. Correct?**

That is mistaken. The singleton hierarchy guide in the partner-built Zoom plugin (Anthropic's knowledge-work-plugins repository) counts 35 controllers in total, a controller being the object that groups one feature domain. Only 15 of them are cross-platform.

| Category | Count | Platform |
|---|---|---|
| Cross-platform controllers | 15 | Windows, macOS, Linux |
| Windows-only controllers | 20 | Windows only (`#if defined(WIN32)`) |
| Total | 35 | |

The 20 Windows-only controllers are not available on other platforms. The guide's cross-platform group includes the audio, video, share, chat and recording controllers, while its Windows-only features include live streaming, Q&A, interpretation, polling and whiteboard.